Aisha, a backend developer, keeps repeating the same database migration steps and wants a Claude Code add-on for them. She has only a one-line idea and would like to be led from that idea to a finished result.

The command `/plugin-dev:create-plugin`, from Anthropic's plugin-dev toolkit, is an end-to-end guided workflow for creating Claude Code plugins from scratch, similar to the feature-dev workflow. It takes an optional description of the plugin:

```bash
/plugin-dev:create-plugin [optional description]

# Examples:
/plugin-dev:create-plugin
/plugin-dev:create-plugin A plugin for managing database migrations
```

Since Aisha already knows what she wants, the second example fits her case: she types the command followed by her description. Someone without a ready sentence can run the command alone, because the description is optional. The workflow then proceeds through eight phases, from Discovery to Documentation.